**When should my UI drop its spinner: at `workflow_run.status_ended` or later?**

Later, since the agent replies after the run ends. Take a Claude Managed Agents (beta) contract-review agent asked which of 300 contracts have a change-of-control clause. It starts a run, and the stream shows `workflow_run.created`, then `workflow_run.status_running`. Phase events mark each phase, and every thread the run creates sends `session.thread_created` with the run's `workflow_run_id`. Next comes `workflow_run.status_ended` with `result: {"type": "completed"}`.

Only then does the agent answer, "41 of the 300 contracts have one," and `session.status_idle` arrives with `end_turn`. That idle is the cue, provided every run you saw created has ended and your own request, such as an interrupt, didn't cause it.